A network administrator keeps adding entries to a list of destinations that company machines must not reach, and he suspects that agents running on those machines will find ones he never thought of. Block takes the opposite starting point. Bradley Axen, who leads AI capabilities at Block, told Anthropic in an interview published October 8, 2026, that a big part of Block's security story is building systems that are secure by default. His example was "a network allow list instead of a deny list." A deny list names what is blocked, while an allow list names what is permitted. According to Axen, defaults of this kind stop the worst kinds of problems. He mentioned them alongside remote workstations, which he considers easier to secure than employee laptops.